**How to review the Phase 1 gate post in oncall-kit**

The oncall-setup skill in Anthropic's oncall-kit repository has Claude stop at a gate, a point for human review, after each setup phase. Phase 1 (Mine) drafts triage playbooks from past incidents, and its gate post must open with a verifiable header of mechanical self-checks. A reviewer can work through the post in this order.

1. **Check the incident count.** The header gives the count of the mined incident-ID list. That count must equal the number of entries in `lessons.md`, and the list must contain zero holdout IDs (incidents kept out of mining for Phase 3 validation) or excluded IDs. The post states the checks and their results.
2. **Find the routing line.** It must read exactly "Routing conflicts: none" or "Routing conflicts: [list]". Resolving a conflict silently is forbidden, and the line makes silence impossible.
3. **Read the sample row.** One row from a correlation table ("if you see X and Y, it means Z") appears with its provenance tag, such as `(seen 1×, unverified)`.
4. **Confirm each target individually.** A standalone checklist gives every routing-tree handle and every correlation-row action target, meaning anyone who could ever be @-mentioned or paged, on its own line. These are the rows that a poisoned or mistaken mining pass would weaponize, so each is confirmed separately instead of being skimmed inside 40 drafts.
5. **Rule on each failure class.** After the header come a summary table (class → incident count → confidence) and the draft files, all reviewable markdown. Claude asks the human to correct, delete or confirm each class.

Passing the gate does not clear low-confidence marks. Those rows stay marked, and only repeated confirmation in production removes the annotation.